**How should Claude work in channels with guests** is the Claude Tag setting that decides whether Claude answers in a Slack Connect channel, meaning a channel your Slack workspace shares with another company. It is the same setting that governs channels that include guests. With **Restrict**, the default value, Claude doesn't answer in the Slack Connect channel and posts no notice when someone mentions it. With **Channel only** or **Full access**, Claude answers there.